**Writing a backdrop mod for Claude Code older than v2.1.323**

On a Claude Code build from v2.1.319 up to but not including v2.1.323, a mod names its Desktop app backdrop with `id` and sets the color scheme with `colorScheme` nested in the `backdrop` object. Its `ui.render` hook reads `e.props.id`. From v2.1.323, the same information goes in `scene`, read as `e.props.scene`, and in a top-level `overrideColorScheme` field of the `$.theme.set` call.

```javascript
// Before v2.1.323
await $.theme.set({ backdrop: { id: 'night-sky', colorScheme: 'dark' } })
// v2.1.323 or later
await $.theme.set({ backdrop: { scene: 'night-sky' }, overrideColorScheme: 'dark' })
```